**Q: My Wi-Fi is flaky. Am I right that Claude Code's Remote Control keeps retrying for around half an hour after a dropout?**

Yes. Claude Code 2.1.232 made Remote Control keep reconnecting for about 30 minutes after a network blip. It also stopped dropping after a few blips spread across an hour.

A related change in that release affects people who run more than one Claude Code on a machine. Resuming a conversation no longer silently takes Remote Control away from another Claude Code on the same machine that still has it. For moving it deliberately, the changelog's instruction is to "run `/remote-control` there to move it".